**Q: Does Freedom Forever use Claude Agent SDK just for reading permit emails?**

Email is only one of the jobs. Anthropic's case study says Claude Agent SDK serves as the solar installer's primary agent framework for production workflows, with a single, unified framework powering automation across the business. The system submits permits on third-party utility and municipality websites and processes incoming permit emails in real time. It also connects to Freedom Forever's custom CRM (customer relationship management system) for scheduling, task completion, file analysis and human handoffs. The permit email agent is the company's highest-volume deployment, but it runs on the same framework as the other workflows.